**Sessions in the Zoom Video SDK for Web: start, host and password**

A Zoom Video SDK for Web session begins when its first user joins, according to the video-sdk skill of the partner-built Zoom plugin in Anthropic's knowledge-work-plugins repository. Its host is the user whose JWT, the token passed to `client.join()` as `signature`, has `role=1`. The `password` argument is optional, but if the host has set a password, all users are required to provide it.

```javascript
await client.join(topic, signature, userName, password);
```